Silence after mentioning `@Claude` in a Slack group DM, with neither an answer nor a notice, calls for two checks. Look at whether Claude is one of the participants; if it isn't, begin a new group DM with Claude included. If Claude is there, the workspace may still run the earlier Claude in Slack. Ask your admin to move it to Claude Tag.